Searching biomedical literature and research articles is the stated purpose of one plugin offered in the Claude marketplace. A person who wants that kind of search in Claude will find it under the name PubMed. The full wording used for the PubMed plugin on its marketplace page is "PubMed MCP server for searching biomedical literature and research articles."